To find invoices that are missing, a business can check the list of open invoices that a vendor sends, known as a vendor statement. That use is permitted for Claude, while creating entries from the statement never is, because the document serves reconciliation and is not itself a bill. The skill that draws this line is ap-processor, which processes accounts-payable documents in Anthropic's Small Business plugin.